**Will my self-hosted sandbox experience transfer?**

*I've operated workers for self-hosted sandboxes for a while. Now we're hosting the Claude Managed Agents server too. How much of my worker setup do I have to relearn?*

Most of it carries over. Workers for a self-hosted Claude Managed Agents server run the way they do for self-hosted sandboxes: you use the same `ant beta:worker` commands and the same SDK workers.

One deployment style drops out. A self-hosted server sends no webhooks, so workers triggered by webhooks don't work with it. If any of yours start that way, move them to another method.

Setup also begins in a different place. You create the environment and its key with `cma-server-admin bootstrap`, the server's admin CLI, and not in the Claude Console.